**Why existing install instructions weren't recognized**

Nadia's README already explains installation, yet her plugin check says no install line exists. Her text puts the command on one line and the plugin's name on the next.

The `Advice` block in Claude Code's `claude plugin validate` (v2.1.295 or later) looks for a specific shape. An install line counts when `plugin install`, or the short form `plugin i`, is followed on the same line by one of two things:

* `<plugin>@<marketplace>`
* the plugin's name and `--marketplace <source>`

Both spellings are accepted: `/plugin`, used inside a session, and `claude plugin`, used in a shell. Each of these lines counts:

```text
/plugin install deploy-helper@acme-tools
/plugin install deploy-helper --marketplace acme/tools
claude plugin i deploy-helper@acme-tools
```

Nadia rewrites her instructions as a single line in the first shape and validates again.